**Q: What's editable on an existing Managed Agents memory? Text only?**

Text, location, or both. A memory in a Claude Managed Agents memory store (beta persistent storage that outlasts sessions) has `content` and a `path`, and the update endpoint can modify either field. Changing `path` amounts to a rename. You target the memory by ID with `POST /v1/memory_stores/{memory_store_id}/memories/{memory_id}`, which the Python SDK exposes as `client.beta.memory_stores.memories.update()`. This request changes both fields at once:

```python
client.beta.memory_stores.memories.update(
    mem.id,
    memory_store_id=store.id,
    content="Always use tabs, not spaces.",
    path="/archive/2026_q1_formatting.md",
)
```

For a pure text edit, send just `content`. For a pure rename, send just `path`.